Planning his father's retirement party, Wei has told Claude he wants to figure out which parts to hand to AI, but the chat is drifting between cake ideas and playlists. Claude Academy's AI Fluency Framework Foundations course suggests three questions to explore together when building a delegation plan, a simple division of a task between a person and AI. First, what is the overall vision for the task, and what does a good result look like? Second, what different pieces of work are needed to get there? Third, which of those pieces require human expertise, creativity or judgment? Wei can raise them with Claude in turn. He might describe a relaxed evening with old colleagues, list the venue, invitations, food and speech as the pieces, and mark the speech and the guest list as needing his own judgment.